No Claude model offers a non-beta route into Apple's Foundation Models framework. Whether an app selects `claude-sonnet-5`, `claude-opus-4-8` or `claude-haiku-4-5-20251001`, the integration carries the same beta label on the Claude API. The endpoint family doing the work underneath is the Messages API, and the Swift library that connects it to Apple's framework is Claude for Foundation Models. Teams should expect that interfaces could shift while the beta lasts, since the OS 27 releases and Xcode 27 that the package needs are in beta as well.